**`send_to_user` and wait-answer wording raise the odds only**

A `send_to_user`-style tool and the recommended text for answering a `wait` call both serve the same goal with async tools on the Claude Messages API: getting Claude's reply or report to the application. Each makes that more likely, and neither makes it certain, since Claude can still write text and then call `wait`. The benefit also varies by model. The recommended wait-answer text helps less on Claude Fable 5 than on the other models.